**Why Claude may keep reading a new Slack channel with a `null` mode**

Claude might never stop reading a Slack channel on its own even though the beta Claude Tag API (Claude Enterprise organizations only) returns `null` for that channel's reply mode. Timing can explain it: someone attached the channel to an on-call setup before Claude was first used in it. A channel in that position can begin in the mode named `always_awake`, labeled **Always awake** in claude.ai, and whoever attached it is free to choose a different one.